`type` in a Claude Managed Agents (beta) session budget always has the value `limit`; C# and Go write the field as `Type`. It accompanies `max_list_cost`, which holds the cap itself. This Python call creates a session capped at $1.25, given as 125 cents:

```python
session = client.beta.sessions.create(
    agent=agent.id,
    environment_id=environment.id,
    budget={
        "type": "limit",
        "max_list_cost": {"amount": "125", "currency": "USD"},
    },
)
```

Most session samples need changes to work on Amazon Bedrock.